Tomás is a data engineer who is used to Claude Code working with his own access. In Slack he wants the same arrangement: a quick task that uses the tools he linked to his own account, not the shared setup in the team channel.

The fit in Claude Tag, Anthropic's hosted Slack app, is a one-to-one direct message. A DM runs on the user's own claude.ai account, with the connectors that the user added to that account. That makes it the closest match to a Claude Code session on one's own credentials. Tomás opens a direct message with Claude and describes the task there. One limit matters: the DM uses his connectors rather than the connections an admin set for the channel. If the task needs a service that only the channel is connected to, he should tag `@Claude` in the channel.